**Where a mod keeps a value it can afford to lose**

Some values in a Claude Code mod don't matter if they disappear. The active tab of a two-tab pane is one example. Such a value can be dropped whenever the mod's JavaScript module reloads, for instance after an edit during development. The storage that fits is a plain module-level variable, whose lifetime ends at that reload. The reverse is also worth knowing: a value that resets each time you edit the module may be one that lives in such a variable.